**After updating a user profile with the Claude API, do I just get an OK back, or the profile itself?**

You get the profile. The Update User Profile endpoint, `POST /v1/user_profiles/{user_profile_id}`, returns a `UserProfile` object, the record of an entity your platform serves through the API. In an example 200 response its `type` is `"user_profile"`, and the other top-level fields are `id`, `access_type`, `created_at`, `updated_at`, `enforcement_actions`, `enforcement_status`, `external_user_details`, `metadata`, `name` and `programs`. An excerpt:

```json
{
  "id": "uprof_011CZkZCu8hGbp5mYRQgUmz9",
  "access_type": "application",
  "enforcement_actions": [],
  "enforcement_status": "unrestricted",
  "metadata": {},
  "name": "Example User",
  "type": "user_profile"
}
```